**Q: An exchange account has no wallet address, so what on earth goes in `identifier` when it's sent to Tres? And how do I write the platform?**

The account name goes there. In the TRES `updateBatchInternalAccounts` mutation, the `tres-wallets-upload` skill of the TRES Finance plugin for Claude Code sets both `name` and `identifier` to the account name, because exchanges have no blockchain address. `parentPlatform` is the exchange's `id` uppercased, so `binance_exchange` becomes `BINANCE_EXCHANGE`. The skill also sends `tags` and `enforceCollectTransactions: true`, along with the credentials in `platformKeys`:

```json
{
  "name": "<accountName>",
  "identifier": "<accountName>",
  "parentPlatform": "<EXCHANGE_ID_UPPERCASE>",
  "tags": ["<tag1>"],
  "enforceCollectTransactions": true,
  "platformKeys": "{\"api_key\": \"...\", \"api_secret\": \"...\"}"
}
```